Admin and Billing members of a customer's Claude organization receive Anthropic's emails about Linked billing, the Claude API beta that lets the organization pay for a developer's app usage. An email goes out when the connection between the organization and the app is made. Another goes out when the customer unlinks the app. Anthropic also writes when spend reaches 80 percent of the app's spend cap, which is the monthly limit on what the app can bill that customer.